**Token audience for AWS roles in Claude Tag**

The token audience for AWS roles connected through Claude Tag's federated agent access is `sts.amazonaws.com`. That value is the same for every organization, so it doesn't distinguish one organization's identity tokens from another's. The IAM role's trust policy should therefore be conditioned on the token's `sub` claim, which is the subject, as well as on the audience.